A Claude response finishes normally, carrying no error and no special `stop_reason`, yet it contains `"Conversation Topic 3"` where the schema allowed only `"Conversation topic 3"`. This can happen with Claude Mythos Preview and models numbered 5.5 or lower, such as Claude Haiku 5.5. The returned value differs from the schema in capitalization alone, usually at the start of a word after a space. The cause is that structured outputs on those models leave the capitalization of string `enum` and `const` values unguaranteed, in strict tool use (`strict: true` on tools) as well as in JSON outputs.